"AI Fluency: Framework & Foundations" is the earlier course that participants should complete before starting "AI Fluency for educators" on Claude Academy, if they want a deeper understanding. The reason is that the educator-focused course covers the foundational AI Fluency concepts only lightly. Feedback and questions from the earlier course also helped shape the educator course.